At a university lab, Wen keeps a hand-edited roster of who belongs to the group's Anthropic organization. She would like a Rust job to print the real roster and adjust individual people's records, and she also expects it to add a person outright.

The first two goals match the beta users resource of the Anthropic Rust SDK, `client.beta().organization().users()`. `list(UserListParams)` calls `GET /v1/organizations/users` and returns `Page<BetaOrganizationUser>`. For one person at `/v1/organizations/users/{user_id}`, `retrieve(UserRetrieveParams)` uses GET and `update(UserUpdateParams)` uses POST, and both return `BetaOrganizationUser`.

Her third goal has no match here, because `users()` has no `create` method. Invites are a separate beta resource, `client.beta().organization().invites()`, which does offer `create(InviteCreateParams)`.

```rust
// params: UserUpdateParams
client.beta().organization().users().update(params).await
```